**Q: Each turn, our support bot fixes typos in earlier user messages and refreshes its tool definitions before calling the Claude API. Any risk on newer models?**

Yes, on Claude models with preserved thinking. Three kinds of change to the conversation history invalidate every thinking block (Claude's returned reasoning) that comes after the change: editing earlier messages, rebuilding the system prompt or tools, and summarizing earlier turns in place. Your typo fixes fall under the first and your tool refresh under the second. Once later thinking blocks are invalid, the request can fail with a 400 error. Leave past turns, the system prompt and the tools as they were, and rely on mid-conversation system messages and server-side context management to do that work.